Claude Fable 5 handled a migration at Cognition, the company behind the AI software engineer Devin, that had tripped up earlier models. It first stated the invariants it would hold itself to, meaning the conditions that had to stay true throughout the work, and then executed against them. For comparison, a prior Opus model had technically finished one Cognition database migration but introduced a series of subtle bugs along the way.